A sudden jump in one employee's AI spending, far above that person's norm, leads to a conversation at Ramp that starts with "what are you working on?" The answer decides what follows. Work that can be turned into a platform becomes a joint effort to expand its impact, with cost reduction coming later, while a mistake gets help to correct it. Speaking with Boris Cherny for Anthropic's Office Hours series, Staff Software Engineer Austin Ray said both he and CTO Rahul Sengottuvelu have done this outreach.